An internal wiki for an airline's crew-scheduling helper has three unfinished entries: what actions can be allowed, which bundles of access can be assigned, and what kinds of logged events exist. The engineer writing it expects to hunt through three separate references. The helper runs on Claude Models on Google Cloud (Anthropic managed), in which Anthropic operates the Claude API for a Google Cloud project.

One link serves all three entries. The reference "IAM permissions for Claude Models on Google Cloud (Anthropic managed)" collects that offering's permissions, roles, and audit log types on a single page: https://platform.claude.com/docs/en/api/claude-models-on-google-cloud-anthropic-managed-iam-permissions.

As its name says, the reference is for the Anthropic managed offering, whose roles are `roles/claude.admin`, `roles/claude.user` and `roles/claude.viewer`. He adds a note for a neighboring team whose code uses `AnthropicVertex`. That client belongs to Claude Models on Google Cloud (Google managed), where Agent Platform IAM roles grant access.